**Review: Claude Tag channel instructions for a bug triage channel**

Channel instructions are the rules a person writes for a channel, which Claude Tag reads in every new thread. This set is for a channel that handles bug reports:

```
This channel triages customer bug reports for the billing service.
When a new message contains an error ID, start a thread:
- look the error up in the monitoring tool
- link the dashboard
- propose an owner
Otherwise stay quiet unless tagged.
Keep replies under six lines; link to logs rather than pasting them.
File confirmed bugs in the tracker with the label from-chat.
Investigation is read-only; never touch production.
```

**Purpose and trigger.** The opening line states what the channel is for, and the error-ID rule says what to pick up untagged. With "stay quiet unless tagged", these lines give Claude a defined job. That matters because an unclear role is the likely cause when Claude answers things it should leave alone.

**Length and filing.** The six-line limit and the `from-chat` label are rules meant for every thread, which is what instructions are best for. The same category includes tone, which sources to answer from, and who to escalate to.

**The last line needs backing.** Claude follows instructions closely, but they are guidance and not a hard lock. If touching production must never happen, enforce that with a setting or an access control rather than relying on the sentence.

**Rollout.** Select Configure under any Claude reply to open the channel's settings page and enter the text there. Edits apply to new threads, so test in a fresh one. If Claude does not respond in the channel at all, it is likely not turned on there; ask whoever manages Claude Tag to enable it.